At the end of a renovation, a contractor has links out to subcontractors and a few open requests for invoices and photos, and he wants to see them all and close the ones that are finished. He runs his paperwork through Voltn, a European file sharing and collaboration platform. The Voltn connector for Claude lists tools for shares and for deposit links, which it uses to request files from third parties. They include:

```
list_shares
revoke_share
create_deposit_link
list_deposit_links
revoke_deposit_link
request_files_by_email
```

The connector's listing says links can be revoked at any time. The contractor can ask Claude in plain words to show his current shares and deposit links, revoke the finished ones, and email the plumber a request for the last invoice.